**Five states of a Claude API environment work item**

An environment work item in the Claude API's beta Environments reference is reported in one of five states: `"queued"`, `"starting"`, `"active"`, `"stopping"` or `"stopped"`. Whichever applies at the moment is the item's current state as recorded with its lease on the server. The value is carried in the `state` field of the `BetaWorkLeaseState` object, which represents that lease.